Marek analyses sensor data and reviews his colleague's scripts. He notices that an automated comment about a mistake on lines 5-6 links to a slightly wider stretch of the file, and he wonders whether the link is off.

It is intended. The `/code-review` command of the code-review plugin (in anthropics/claude-plugins-official) tells Claude that a code link in an inline comment should provide at least 1 line of context before and after, centered on the line being commented on. The command's example matches Marek's case: a comment about lines 5-6 should link to lines 4 through 7, one extra line on each side.

One line is the minimum, so a link may show more, provided the commented lines stay in the middle. The range goes after the `#` that follows the file name, at the end of a GitHub link containing the full git sha.